**Q: My pipeline scores the sentiment of every tweet, so the same tool has to run each time. I can force that on any Claude model, right?**

You can force it, but only some models accept the request. The Claude API's `tool_choice` parameter can make Claude use one particular tool, which suits a job like yours. Set `type` to `tool` and supply the tool's name, shown here in Python:

```python
tool_choice={"type": "tool", "name": "print_sentiment_scores"}
```

Claude Haiku 5.5 accepts forced `tool_choice` (`{"type": "tool"}` or `{"type": "any"}`). Claude Opus 5.5, Claude Sonnet 5.5 and Claude Fable 5.1 reject it with a 400. On those three models, use `tool_choice: {"type": "auto"}` with an explicit instruction naming the tool, add `"strict": true` to the tool definition, or use structured outputs (`output_config.format`).